**Serving plugins from a subfolder of a monorepo**

Kwame's team keeps everything in one large repository, and their plugin collection sits in `tools/claude` on a branch named `stable`. He is about to copy that folder into a separate repository so that the app can find it.

The copy is unnecessary. In Claude Desktop on 3P, the third-party deployment, `github` and `git` entries of the managed-configuration key `allowedPluginMarketplaces` (since 1.17377.1) accept two optional fields. `path` names the folder that contains the marketplace when it isn't at the repository root. `ref` takes a commit SHA, a branch or a tag, and an empty `ref` follows the default branch.

```json
{
  "source": "github",
  "repo": "example-org/monorepo",
  "ref": "stable",
  "path": "tools/claude"
}
```

Some automatic installs need a full commit SHA in `ref`, so a branch name is not enough in those cases.